A QA tester for a pet-supply store wants to know what happens if the assistant asks to display a product that no search or lookup ever returned. Will a ghost item appear on the page?

In anthropics/commerce-agents it will not. Each display component has an enrich hook, the server-side function that fills in facts from records tools returned in the session. The hook drops any id without provenance and appends a note naming the dropped ids, and the model reads that note. If some valid ids remain, the component goes ahead with them. If nothing is left, the hook raises `PresentationRefused`. How that reaches the model depends on the refusal: when it names a gate, it comes back as a held call, and otherwise it comes back as an error. Her test plan should cover the partial drop and both refusal outcomes.